**Does Anthropic publish actual prompt wording for Claude Fable 5.2, or only general tips?**

*Ten years of backend work, little patience for vague advice.*

You get both. The "Prompting Claude Fable 5.2" page of the Claude Platform docs supplies prompt text along with its advice:

`https://platform.claude.com/docs/en/build-with-claude/prompt-engineering/prompting-claude-fable-5-2.md`

It also states the order in which to apply the advice, so find that sequence before you start editing your prompts. Although only Fable appears in the title, this is the prompting guide for Claude Mythos 5.2 too. Capabilities, API changes and availability for those two models are on a separate page, `https://platform.claude.com/docs/en/models/fable-5-2/whats-new-fable-5-2.md`.